`/product-legal:customize`, in the product-legal plugin of Anthropic's claude-for-legal repository, fixes an order for editing a product counsel profile. Claude is told to show the current value, ask for the new value, explain what changes downstream, confirm, and only then write it to the config. One of the skill's guardrails limits the scope as well: "One change at a time." Claude is not to re-ask the whole interview used for first-run setup.